The Salesforce in Claude plugin, released in beta by Anthropic and built with Salesforce, includes 37 skills. They are aimed at the work that account executives do every day. Account research, call prep, pipeline review, and CRM updates are among the tasks that the skills cover, using the seller's Salesforce data under the seller's existing permissions.